`anthropic_actor` signals, in the Claude Compliance API Activity Feed, that Anthropic acted on the organization, for example through internal tooling. This `actor.type` value comes with an `email_address` field that is always `null`. The field is present only so the shape is consistent with `user_actor`; Anthropic operators are not represented by individual email.